**From one case's price to the whole run's price**

Take an eval of a Claude app with 100 cases repeated 3 times each. If the pilot's median input and output tokens, priced at the model's $/MTok rates, work out to $0.02 per case, the full run comes to $6. That multiplication is the full-run formula, `N cases × R reps × $C`. To keep the assumptions visible, the write-up also states the pilot's case count M, the token range, low and high values for $C and for the total, and the minutes expected.